**Writing a helper that fills in `Name` and `Type` for built-in tools** *Long-time Go developer. Zero values normally serialize as empty strings, so I planned a helper to populate these fields on every Anthropic-defined tool. Worth it?*

Mostly not. On these structs in the Anthropic Go SDK, `Name` and `Type` are `constant.*` types, and their zero value marshals correctly. A bare literal is therefore a complete declaration, as with the bash tool below. Your instinct does apply to the tool-search params, `ToolSearchToolRegex20251119Param` and `ToolSearchToolBm25_20251119Param`: their `Type` is a string enum, and you must set it yourself.

```go
bash := &anthropic.ToolBash20250124Param{}

search := &anthropic.ToolSearchToolRegex20251119Param{
    Type: anthropic.ToolSearchToolRegex20251119TypeToolSearchToolRegex20251119,
}
```